**Q: I changed "should" to "must" in our Claude app's system prompt and reran the eval. Nothing moved. Is the eval broken?**

More likely the edit was too weak to register. Rewording one line rarely has an effect larger than the eval's noise floor (its run-to-run score variation), and a change below that floor gets kept or reverted largely by chance. When hill-climbing against an eval, fix the targeted behavior at its root. Find the section of the prompt that causes the behavior and rewrite it, or add the rule or capability that is missing. A root fix still counts as one change, even if it edits several places, as long as it tests one hypothesis about why the cases fail.